**Q: Getting `bound to a different conversation` errors from Claude Fable 5.1. My harness tidies up old turns between requests. Related?**

That error and a harness that edits earlier turns both point to the same fix on Claude Fable 5.1: keep the conversation history append-only. Append-only means that each request adds new messages at the end of the history and leaves earlier ones unchanged. Send each assistant turn back exactly as the Claude API returned it. The same rule covers turn-scoped system messages (beta), the `role: "system"` entries with `clear_at: "next_user_message"`. Deleting or rewriting old copies counts as editing earlier turns and invalidates the thinking blocks that came after them, so leave them in the array.